The Claude Code hooks shipped in the `claude-code-config` directory of Anthropic's repository anthropics/cwc-long-running-agents have three requirements: `bash`, `git` and `python3`. The role of `python3` is JSON parsing, which the hooks perform through it. One warning applies: when `python3` is not available, the hooks silently no-op, which means that they do nothing and give no message about it.